# Required versus optional charts in initiating-coverage Task 4

The initiating-coverage skill, part of the equity-research plugin in Anthropic's financial-services repository, sorts the charts of an equity research report into required and optional groups. Its chart index lists 25 required charts and 10 optional ones.

| | Required | Optional |
|---|---|---|
| Count | 25 | 10 |
| Numbers | 01–18 and 28–34 | 19–27 and 35 |
| Resulting total | 25 | 26–35 once added |

**Required, stock and financial performance.** This group holds stock price performance over 12–24 months (chart_01), revenue growth trajectory (02), revenue by product (03), revenue by geography (04), gross margin evolution (10), EBITDA margin progression (11), free cash flow trend (12), an operating metrics dashboard (13) and a Bull/Base/Bear scenario comparison (14).

**Required, company and market.** These are the company overview/timeline (chart_05), key milestones timeline (06), organizational structure (07), product portfolio overview (08), customer segmentation (09), market size evolution (15), competitive positioning matrix (16), market share breakdown (17) and competitive benchmarking (18). Chart 15 covers the total addressable market, or TAM. Seven valuation charts, numbered 28–34, complete the required set.

**Optional.** The ten extras are customer acquisition trends (chart_19), unit economics evolution (20), product roadmap timeline (21), geographic expansion map (22), R&D investment trends (23), sales and marketing efficiency (24), working capital trends (25), debt maturity schedule (26), ownership structure (27) and analyst price target distribution (35).

Several subjects appear on both sides in different forms. Customer segmentation is required while customer acquisition trends are optional. The product portfolio overview is required and the product roadmap timeline is not. Revenue by geography must be drawn, but the geographic expansion map can be left out.